**How the Code Modernization plugin measures its own use**

Code Modernization is an Anthropic plugin for Claude Code, published as `code-modernization` in the `claude-plugins-official` marketplace. It helps assess, plan and modernize legacy codebases. It also counts how it is used, so that its next version can be better.

Every value the plugin sends is a whole number. Code, file names, system names, paths, prompts and anything a user typed are never sent. Counts of 100 or more are rounded to two significant figures: 17,727 is sent as 18,000. A figure therefore shows roughly how large a system is without showing exactly which system it is.

The plugin has no channel of its own for these numbers. It makes no network call and adds no identifier. The counts travel through Claude Code's own telemetry, so when that telemetry is off, nothing reaches Anthropic. The one file the plugin writes for this purpose is `telemetry-state.json`, a small file of hashes kept in the plugin's own data folder so that the same counts are not sent twice.

Collection is done by five small hooks, pieces of code that run when a particular event occurs. They run at these moments:

1. A user types one of the plugin's commands.
2. A turn ends and the counts have changed.
3. Something fails: a tool call errors, or a model call ends a turn.
4. One of the plugin's own scripts raises an error.
5. A session starts, once per plugin version on each machine.